An office, a VPN, a proxy, a data center, a CI system, a self-hosted sandbox worker: any of these that sends covered requests to your Claude Platform or Claude Enterprise organization needs its public addresses noted, IPv4 and IPv6 alike. Your own current connection counts too. Addresses at home or on mobile are less dependable, since they can often shift unannounced. Collect all of this up front, before you switch on the organization's IP allowlist, the beta setting that turns away covered requests from unlisted ranges.